Several choices can come due together while hill-climbing a Claude-powered app on an eval: the scope of allowed changes, the next change to attempt, and whether another round is worth spending. Related decisions like these need not be separate prompts. Up to four of them fit into one batch, each with between two and four concrete options and the recommendation listed first as "(Recommended)". The `/claude-api hillclimb` workflow sends that batch as one `AskUserQuestion` call when the tool is available.